**Five strings per weather alert**

An application reading alerts from the Ruby weather server in the Model Context Protocol (MCP) tutorial gets five strings for each one: the kind of weather event (`event`), the area covered (`area`), how severe it is (`severity`), what is happening (`description`) and what people there should do (`instructions`). None is optional. The objects arrive in an array described as "Active alerts, empty if there are none". That array is `alerts`, the one required property that the `get_alerts` tool lists in its `output_schema` under the Ruby MCP SDK. Each item's mandatory fields are declared with this line:

```ruby
required: ["event", "area", "severity", "description", "instructions"]
```